# Troubleshooting: the setting is false, but the behavior continues

**Applies to:** the Compliance API endpoint Get effective organization settings, `GET /v1/compliance/organizations/{organization_id}/settings`, which reports an organization's enforced settings. For the three booleans below, false does not shut off everything that the name suggests.

**Symptom: members use Claude Code's bypass permissions mode while `claude_code_desktop_bypass_permissions_enabled` is false.**
This flag belongs to a former admin setting, and false is no evidence that the mode is blocked. The fix is made in Claude Code's managed settings: set `permissions.disableBypassPermissionsMode` to `disable`.

**Symptom: reviews are still being started while `claude_code_review_enabled` is false.**
The flag, labeled "Allow code review", tells you whether Claude can review the organization's pull requests through Code Review. With it off, members remain able to start reviews from Claude Code. If the thing you noticed is a tip about Code Review on a pull request, look at `claude_code_review_tips_enabled` ("Show tips on pull requests"), which reports whether Claude adds those tips.

**Symptom: Claude reads stored Claude Data queries while `claude_data_certified_queries_enabled` is false.**
The flag, labeled "Certified queries" under "Data", reports whether the organization can certify Claude Data queries and artifacts as trusted. The queries are kept in a plugin that an admin chooses, and Claude can read them wherever that plugin is installed, even when the flag is false. The opposite surprise has a related cause: if the flag is true and queries cannot be certified, check whether an admin has chosen the plugin, because that step has to come first.